**The two forms of a vaulted MCP credential**

An MCP credential kept in a Claude Managed Agents (beta) vault is either an OAuth credential or a static bearer token. The OAuth form comes with auto-refresh, while the bearer token form is static. A vault is the store of credentials that Anthropic manages for the developer, and it holds both forms alongside a separate category, `environment_variable` credentials.